A selected jailbreak tester is free to say in public that Anthropic runs a model safety bug bounty and that they were chosen to take part in it. Those are the only two facts that can be shared without express permission. Confidentiality is protected by a non-disclosure agreement that all participants, without exception, sign in order to join Anthropic's Model Safety Bug Bounty Program on HackerOne.